A freelance bookkeeper named Tobias has heard that he can teach his AI agent his month-end routine, but he assumes it means writing a program with many files. He doesn't code and nearly gives up.

The Agent Skills format asks much less of him. At its core, an Agent Skill is a folder that contains one file called `SKILL.md`, and that file is the only required item in the folder. His whole skill can look like this:

```
month-end-close/
└── SKILL.md
```

In `SKILL.md` he puts the skill's `name` and `description` and then the instructions for closing the books. Scripts, reference documents and templates can be added to the folder, but all of them are optional, so Tobias has a complete skill without writing any executable code.